**Claude apps gateway: SSRF checks for upstreams other than `provider: anthropic`**

Claude apps gateway checks upstreams other than `provider: anthropic` differently from those its server-side request forgery (SSRF) guard covers. When it loads the config, the gateway refuses a `base_url` that names a blocked address, such as a link-local or cloud-metadata address, or that names a metadata hostname. The provider's SDK then connects without the DNS check, which is the step where the guard resolves a hostname and inspects the resulting address.